**I ported my batch-listing code to `AsyncAnthropic` and I'm unsure whether to `await` the list call or loop over it. Which is right?**

Both are valid in the Anthropic Python SDK, and they do different jobs. Claude API list methods are paginated. `async for` walks through the items on all pages, while `await` hands you a single page object.

```python
import asyncio
from anthropic import AsyncAnthropic

client = AsyncAnthropic()


async def main() -> None:
    # Items across all pages
    async for batch in client.messages.batches.list(limit=20):
        print(batch.id)

    # One page object
    first_page = await client.messages.batches.list(limit=20)
    print(len(first_page.data))


asyncio.run(main())
```

Note that the `async for` line has no `await` in front of the call. Choose it when you want every Message Batch, and choose the awaited form when you want to work with one page at a time.